# Worked example: two `allowedProviders` lists on one laptop

An administrator manages laptops running Claude Code v2.1.285 or later, the versions that support the managed `allowedProviders` setting. Until the key is set, every provider is available.

**Step 1: the machine's list.** The managed settings file on each laptop contains:

```json
{
  "allowedProviders": ["bedrock", "foundry"]
}
```

A developer whose session uses Google Cloud's Agent Platform is now refused at startup, with a message identifying what selected that provider and the steps to continue. The same refusal would come at login, or at the next API contact if the developer switched to an unlisted provider partway through a session.

**Step 2: a server list arrives.** Server-managed settings later deliver:

```json
{
  "allowedProviders": ["anthropic", "bedrock"]
}
```

Lists from the machine's own admin sources, meaning MDM policies and managed settings files, keep applying. A session may use only what both lists contain, which here is `"bedrock"`. The server list removed `"foundry"` but couldn't add `"anthropic"`. Had there been no machine list at all, the server's list would have reached only sessions that fetch server-managed settings.

**Step 3: Cowork doesn't start.** A user signed in to claude.ai opens Cowork in Claude Desktop, running on their own machine, and it is refused at start. That use of Cowork counts as `"anthropic"`, and the machine's list lacks it.

**Step 4: the trade-off.** The administrator edits the machine's file:

```json
{
  "allowedProviders": ["anthropic", "bedrock", "foundry"]
}
```

Both lists now share `"anthropic"` and `"bedrock"`, and Cowork can start. The same change also opens the list to direct Anthropic sessions.